**Q: I'm new to the Claude API. My tools return big records, and Claude needs only a short summary of them. Can I stop all that data from landing in the tokens I pay for?**

Programmatic tool calling does this. Claude writes a script that calls your tools, and the code execution tool runs that script in a container. Tool results go to the script, and only what the script prints reaches Claude, so the bulky results stay out of Claude's input tokens.

Suppose an agent must check 40 engineers' timesheets to find who was under 70% utilization. The 40 timesheets stay with the script, and Claude reads a short printout. Code execution time is billed separately from tokens, and Claude Haiku 4.5 doesn't support the feature.